`enabledPlugins`, the Claude Code setting that maps `plugin-name@marketplace-name` to a Boolean, is often written by Claude Code itself. When you install a marketplace plugin, Claude Code writes the plugin's entry from `defaultEnabled`. When you enable or disable a plugin with `/plugin` or `claude plugin enable`, it writes the key for you. A marketplace plugin that has no entry at any scope stays off.